**So if I say no to the CRM import, lead-finder still treats the job as finished with just the spreadsheet. Correct?**

Correct. The lead-finder skill in Anthropic's Small Business plugin offers to write prospects to the CRM only with the business owner's explicit approval, and its output template covers the case of a refusal: "If they decline, the XLSX is the deliverable. That is a complete outcome, not a partial one." The XLSX is the spreadsheet holding the full prospect list with all of its columns. An owner who prefers to keep the list out of the CRM has received the finished work.